`PARTIAL` marks a subagent read that filled only some of its fields in the pre-meeting skill of Claude for Financial Advisors. The skill tells Claude to use it as far as it goes: filled fields enter the prep doc as returned, and each unfilled one is marked "— pending [connector]" with the reason the read gives. Claude is never to re-read to fill the gap. A read stops at `PARTIAL` only where going on would take a write, which no read in this skill makes, or where every call it made returned an error, which a second read would only meet again.